Kwame just set up a Linux development server for his startup, and engineers connect to it from Claude Desktop over SSH. He wants his script `/opt/claude-hooks/scripts/guard.sh` to check shell commands before Claude runs them. The server has no managed settings yet.

He defines a Claude Code `PreToolUse` hook in `/etc/claude-code/managed-settings.json` on the server:

```json
{
  "parentSettingsBehavior": "merge",
  "hooks": {
    "PreToolUse": [
      {
        "matcher": "Bash",
        "hooks": [
          {
            "type": "command",
            "command": "/opt/claude-hooks/scripts/guard.sh"
          }
        ]
      }
    ]
  }
}
```

The `parentSettingsBehavior` line is there because these are the machine's first managed settings. Without it, limits from Claude Desktop's own policies can stop applying in Claude Code. On a machine that already has managed settings, he would merge only the `hooks` block into them. Every engineer the hook applies to must be able to read the file, and the hook isn't tamper-proof, since it runs under each user's login.